**Can I pick a regional endpoint for Claude on Google Cloud, or is it global only?**

The two offerings give different answers. Claude Models on Google Cloud (Google managed), which Google operates on its Agent Platform, offers three kinds of endpoint: global, multi-region and regional. Claude Models on Google Cloud (Anthropic managed), where Anthropic operates the Claude API, uses the location `global`. A regional or multi-region endpoint is therefore a choice that you make on the Google managed offering. If you are moving a setup from that offering to the Anthropic managed one, the location value becomes `global`, whichever kind of endpoint you called before.